**`claude -p` and an unreachable local HTTP hook**

*Q: My script runs `claude -p` behind a proxy, and I have an HTTP hook listening on localhost. If Claude Code can't reach that hook, does it tell me anywhere? I only capture the normal output.*

A: Look at stderr, the standard error stream. Claude Code 2.1.359 (January 5, 2027) added a warning on stderr for when `claude -p` can't reach an HTTP hook on localhost that skips your proxy. Because the message goes to stderr, a script that keeps only standard output will miss it, so capture or display both streams while you investigate. The conditions are narrow: the run uses `claude -p`, the hook is an HTTP hook on localhost, and it skips the proxy.